Section 7, "Third-Party Work", of the claude-tag-plugins Individual Contributor License Agreement v2.2 covers work that is not a contributor's original creation. A contributor may submit such work to Anthropic, PBC separately from any Contribution, the agreement's term for original work of authorship they submit. They must identify the complete details of its source and of any license or other restriction they are personally aware of, including but not limited to related patents, trademarks and license agreements. The work must also be conspicuously marked "Submitted on behalf of a third-party: [named here]".